Suppose an engineer archived a checkpoint of the Access Transparency transparency log (beta) and, months on, wants to understand the math that links it to the checkpoint the Compliance API serves today. That link is a consistency proof, running from the archived tree size to the current checkpoint. Its counterpart, the inclusion proof, shows that a single event is committed in the log. Both proof algorithms, and the Merkle tree algorithm underneath them, are taken from RFC 9162 (https://www.rfc-editor.org/rfc/rfc9162).